**Example of a full MCP progress update, halfway done?**

This Model Context Protocol (MCP) notification, valid under spec 2026-07-28, reports 50 out of 100:

```json
{
  "jsonrpc": "2.0",
  "method": "notifications/progress",
  "params": {
    "progressToken": "oivaizmir",
    "progress": 50,
    "total": 100,
    "message": "Reticulating splines..."
  }
}
```

The method is `notifications/progress`. The token `"oivaizmir"` comes from the initial request and links the update to it. The `progress` value of 50 is the amount completed so far, `total` of 100 is the full amount required, and `message` describes the current work as `"Reticulating splines..."`. Of those four params, `progressToken` and `progress` are required, while `total` and `message` are optional.